**Which parts of my SPIRE token does an Anthropic federation rule look at, and what am I supposed to put for the audience?**

The rule's `match` block checks two claims of the JWT-SVID, the signed token carrying a workload's SPIFFE identity:

```json
"match": {
  "subject_prefix": "spiffe://prod.example.com/ns/inference/sa/worker",
  "audience": "https://api.anthropic.com"
}
```

`subject_prefix` is compared with `sub`, which holds the SPIFFE ID. `audience` is compared with `aud`, so enter the value that you configured spiffe-helper to request, such as `https://api.anthropic.com`.

Although SPIFFE IDs are URI strings, `subject_prefix` treats them as opaque text. An exact ID works, and so does a prefix ending in `*`. Anything more complex calls for a Common Expression Language (CEL) `condition`.